An architect at an insurance software firm is listing everything a long-lived agent would need her team to build: a sandbox, integrations, recall between runs, quality checks, delegation. She wonders how much already exists.

Claude Managed Agents delivers a fully managed, stateful agent experience from eight building blocks:

- **Agents:** definitions with specific tools, personas and capabilities.
- **Sessions:** individual runs started from her own application.
- **Environments:** sandboxes with the right packages and network controls.
- **Tools:** including custom tools on her back end.
- **MCP:** connections to services like Slack and Asana.
- **Memory:** a store the agent reads before starting and writes to when done.
- **Outcomes:** rubrics and graders that define and check what done looks like.
- **Multi-agent coordination:** coordinators delegating to specialists.

She can match each item on her list to one of these blocks.